**What happens to an ask sec-default holds**

An ask held by Claude Code's sec-default mod, meaning one a person's plugin was not allowed to loosen, holds whoever answers it: a terminal's dialog, the IDE pane, the desktop app's card, a host, or nobody. It proceeds as it would with no plugin loaded, going first to auto mode's classifier and then to whoever answers. With nobody to answer, a plain `-p` run, `dontAsk` and a loop in which no prompt can show all refuse it. A teammate under a headless leader waits on its leader, which is the engine's own wait.